Scripts for a walking-tour audio guide are generated stop by stop. The developer used to type the start of Claude's turn herself for three reasons: to skip "Sure, here is your script," to remind Claude which city it was describing, and to resume a script that broke off. Claude Haiku 5.5 rejects such a prefill (a final assistant turn for the model to continue) with a 400 error, so `messages` has to end with a user turn.

Each purpose has its own replacement in the Messages API. For preambles, ask in the system prompt for a direct answer. Context reminders, such as the city's name, belong in the user turn. Continuations move to the user message, with the partial script in place of the bracketed name:

```json
{
  "role": "user",
  "content": "Your previous response was interrupted and ended with `[previous_response]`. Continue from where you left off."
}
```